**Q: Right now every step of my pipeline (summarize, extract tables, draft an email) attaches the same PDF to a fresh Claude request. It feels wasteful. Is there a way to hand it over once?**

Yes, the Claude Files API does exactly that. You upload the PDF a single time, the API returns an ID for it, and each later Messages API request names that ID as `file_id` in a content block instead of carrying the file again. All three of your steps can share one upload.

This saves re-uploading, not input tokens: whenever a message uses the file, its content is billed as input tokens. In TypeScript the calls are under `client.files`, with SDK 0.119.0 or later. The Files API isn't available on Amazon Bedrock or Google Vertex AI.